**On my home laptop the Claude Code installer set up PATH for me. On my work computer it didn't. Is the install broken?**

Probably not. The Claude Code installer leaves PATH unchanged in several work setups, and you add the install directory yourself. Three of these setups are:

- **Managed settings:** your organization's managed settings apply on this computer.
- **Company Mac:** `/Library/Managed Preferences` has a `.plist` file for an app that isn't Apple's.
- **Windows work account:** the `USERDOMAIN` and `COMPUTERNAME` environment variables have different values.

If your shell can't find `claude` in a new terminal, add the install directory to PATH. That directory is `~/.local/bin` on macOS or Linux and `%USERPROFILE%\.local\bin` on Windows. Other setups, such as WSL, are also left unchanged.